The "detach the upstream MCP servers" step of MCP tunnel breach response on Claude Platform (research preview) has two parts. Upstream servers, meaning the MCP servers behind the tunnel, are removed from any Managed Agent sessions that use them, and their URLs stop being passed in the `mcp_servers` block of Messages API requests. The step sits between stopping the tunnel stack and archiving the tunnel. Claude Enterprise responds to compromised tunnels through separate steps.